# Troubleshooting: lost or misrouted MCP notifications over STDIO

These entries cover Model Context Protocol (MCP) clients that use `subscriptions/listen`, the RPC that opens a long-lived notification channel, as designed in SEP-2575 ("Make MCP Stateless", created 2025-06-18). The proposal is Final and historical, so confirm requirements against the current MCP specification.

**Notifications reach the wrong handler.** STDIO carries all subscriptions on a single shared channel, so the client has to demultiplex them. Each notification that belongs to an active subscription MUST include the listen request's ID in `_meta`:

```json
{
  "jsonrpc": "2.0",
  "method": "notifications/tools/list_changed",
  "params": {
    "_meta": {
      "io.modelcontextprotocol/subscriptionId": "<original listen request id>"
    }
  }
}
```

Route on that value. A server that omits it from a subscription notification is breaking the requirement.

**Progress messages are hard to match to a call.** The same correlation pattern covers other server-to-client notifications tied to a specific request. `notifications/progress` uses the ID of the request that originated it.

**No acknowledgment arrives.** A STDIO client may send `SubscriptionsListenRequest` at any time, and the server MUST reply with a `SubscriptionsAcknowledgedNotification`. Silence after the request means that the server has not met this rule.

**Notifications stop after a server restart.** When the connection terminates, as in a crash and restart, the client MUST re-send `SubscriptionsListenRequest` to re-establish its subscriptions.

**A `ping` health check no longer works.** SEP-2575 removes `ping` in both directions. Servers can no longer independently send requests, and any ordinary RPC call from the client already proves server liveness. On STDIO, check process status; HTTP relies on keep-alives and SSE comments.